A senior associate inherits an entity reorganization from a colleague and wants to see what happened on it and when. In the corporate-legal plugin from Anthropic's claude-for-legal repository, the matter-workspace skill keeps a `history.md` file in each matter's folder. It is an append-only event log with the most recent entry at the top, so the latest event comes first and the oldest sits at the bottom.

The log is seeded with one dated entry when the matter is created:

```markdown
## [YYYY-MM-DD] — Matter opened

Intake completed. Slug: `[slug]`. Status: active.
```

The slug is the matter's short name. That entry also has room for any initial context worth preserving beyond `matter.md`, the matter's main description file. The skill's example is "Opened in response to inbound MSA draft from [counterparty]."